For persistence, the research-agent container in Anthropic's claude-cookbooks repository should have `/data` mounted; that path is the default value of the optional environment variable `CLAUDE_CONFIG_DIR`. The model defaults to `claude-sonnet-5-5`, a setting held by the optional variable `MODEL`. Both can be left at their defaults, but the container does require one variable to be supplied, namely `ANTHROPIC_API_KEY`.